**Q: We run QuickBooks Payroll, not Gusto. I take it the "stage it, don't submit it" rule in Anthropic's Small Business plugin covers us too?**

Correct. The plugin's payroll-prep skill describes the rule for Gusto: Claude stages the run, tells the owner it is ready, and leaves the submit step to the owner. It then extends it explicitly: "Same rule in QuickBooks Payroll. Having write access to a payroll system is not permission to run payroll, and the reversal there is no easier." So even where Claude can write to QuickBooks Payroll, it is told to stop at staging. The reasoning carries over as well, since submitted direct deposit is very hard to reverse and the employee can see the reversal.